Requiring that a top-level claim in a JSON Web Token (JWT) equals a particular string is done with exact-match pairs of the form `{claim: value}`. The method is limited to string-valued claims, so a claim of another type has to be checked through `condition`, which takes a CEL expression. In the Anthropic Terraform provider's `anthropic_federation_rules` data source, a federation rule's pairs are found in the `claims` map under `match`.